**Decision guide: where to host a Zoom webhook server**

A Zoom webhook server receives event notifications that Zoom posts to a URL. The webhook server example in the partner-built Zoom plugin's rest-api skill (anthropics/knowledge-work-plugins) sets out what a host must provide and lists hosting options.

**First, check the host against five requirements.**

1. Does it serve HTTPS? Zoom delivers only to HTTPS endpoints.
2. Is the endpoint publicly accessible?
3. Does it support TLS 1.2+ with a valid certificate issued by a Certificate Authority (CA)?
4. Is it addressed by an FQDN, meaning a fully qualified domain name? An IP address does not qualify.
5. Can it respond within 3 seconds?

**Next, pick an option.**

| Option | How the example describes it |
|---|---|
| Heroku | Deploy with `git push heroku main` |
| AWS Lambda | API Gateway plus a Lambda function |
| Vercel or Netlify | Serverless functions |
| Self-hosted | Nginx, Node.js and Let's Encrypt |

**While still developing locally, use ngrok.** It exposes a local server at a public URL:

```bash
npm install -g ngrok
node server.js
# In another terminal
ngrok http 3000
```

The HTTPS address that results, followed by `/webhook`, goes into the Zoom webhook configuration.

**Finally, account for revalidation.** According to the example, Zoom automatically rechecks endpoints every 72 hours. Two consecutive failures bring a first email and four bring a second. At six consecutive failures the webhook is disabled, so the chosen host has to stay available after the initial setup.